**Is 1,568 a pixel count or a token count for Claude images?**

*I have 1,568 written in my notes twice with different units. Typo? And what are the figures for the bigger tier?*

Your notes are right, because the number appears twice on Claude's standard resolution tier. Each model belongs to a tier, and each tier has an edge limit in pixels plus a budget in visual tokens (one token per 28×28 px patch).

| Tier | Maximum edge | Visual token budget |
|---|---|---|
| Standard | 1,568 px | 1,568 tokens |
| High-resolution | 2,576 px | 4,784 tokens |

An image that breaks either limit is scaled down before processing. Check which tier your model is on before you hard-code any values, since the pixel coordinates Claude returns refer to the image after that scaling.